# Glossary: five terms a Claude Opus 5 developer meets on Claude Fable 5.2

**Adaptive thinking.** This is reasoning whose timing and amount the model determines, with the effort parameter setting its depth. Claude Fable 5.2 never turns it off: `thinking: {type: "disabled"}` draws a 400 error whatever the effort level. Claude Opus 5 allows that value at effort `high` or lower, so delete the field when migrating and lower effort to spend fewer tokens.

**Progress update.** A progress update is narration written between tool calls. Claude Opus 5 delivers it in `text` blocks. Claude Fable 5.2 delivers it in `thinking` blocks, never more than one ahead of a tool call. With `thinking.display` at `"updates"` (beta), the narration arrives as text and the reasoning stays hidden. With `"summarized"`, both arrive. Interfaces render the non-empty `thinking` blocks found between `tool_use` blocks.

**`prefix_mismatch_behavior`.** This setting decides what happens to an invalidated thinking block. Editing earlier messages, rebuilding `system` or `tools`, or compacting on the client between requests invalidates the thinking blocks after the change. Claude Fable 5.2 answers a returned invalid block with a 400 error, unless the setting is `"drop_block"`, which makes the API discard the block.

**`fallbacks: "default"`.** This Messages API parameter re-runs a request on another model after Claude Fable 5.2 declines it, in place of a retry that you write yourself. It is in beta on the Claude API and Claude Models on Google Cloud (Anthropic managed), behind the `server-side-fallback-2026-07-01` beta header.

**Legacy ZDR.** This is a legacy zero data retention arrangement. Claude Opus 5 is available under one. Claude Fable 5.2 is not, unless Anthropic expressly authorizes it, because the model requires 30-day retention. On the Claude API, an organization or workspace lacking that retention receives a 400 `invalid_request_error`.